`mount_path` on a `file` resource in Claude Managed Agents (beta) says where an uploaded input file appears in the session, and its value is rooted under `/mnt/session/uploads/`. It does not name a location from the filesystem root. The resource below places the file at `/mnt/session/uploads/data.csv`, not at `/data.csv`:

```json
{ "type": "file", "file_id": "<file_id>", "mount_path": "/data.csv" }
```

Any prompt that directs the agent to this file should spell out the whole path, `/mnt/session/uploads/data.csv`.